`ant auth print-credentials`, a command of Anthropic's `ant` CLI for the Claude API, refreshes the profile's OAuth token if needed when it runs. The token it prints is short-lived, and it is not auto-refreshed once passed through an environment variable such as `ANTHROPIC_AUTH_TOKEN`. Long-running scripts must therefore re-run `print-credentials` before the token expires.